To work out what a Zoom webhook's `x-zm-signature` header should contain, a receiver builds a string from the request timestamp and the raw body, then hashes it with the webhook secret using HMAC-SHA256. The string to sign starts with `v0:` and the resulting signature starts with `v0=`.

```text
payload = "v0:" + x-zm-request-timestamp + ":" + raw_body
expected = "v0=" + HMAC_SHA256(webhook_secret, payload)
```

This formula appears in the Webhooks 5-Minute Preflight Runbook of the partner-built Zoom plugin in Anthropic's knowledge-work-plugins repository.